**`@zoom/rtms` and the manual WebSocket approach**

`@zoom/rtms` is the SDK for Zoom RTMS (Realtime Media Streams), the WebSocket-based feed of live meeting media. The RTMS use-case page in the Zoom plugin, part of Anthropic's knowledge-work-plugins repository, rates the SDK as best for most use cases and links it to an SDK Quickstart. The page's other approach is a manual WebSocket implementation, which it rates as best for full protocol control and documents separately.